**The `ultrathink` keyword in Claude Code**

`ultrathink` is a keyword that Claude Code recognizes anywhere in a prompt. On seeing it, Claude Code adds an in-context instruction requesting deeper reasoning for that turn, while your session's effort setting stays as it was.

```text
ultrathink about why this test fails intermittently
```

Similar phrases do not get this treatment. "think", "think hard", and "think more" are passed along as ordinary prompt text, because Claude Code does not treat them as keywords.